**We built our own sandbox image. Standard upgrade or something more?**

*Question:* Our Kubernetes install of self-hosted Claude Managed Agents uses a sandbox image that we made ourselves. Otherwise it's stock. Can we follow the plain upgrade steps?

*Answer:* Not those alone. A custom sandbox image is one of four things that send a Kubernetes deployment to the customized-deployment steps in Anthropic's upgrade guide. The other three are the egress gateway, the Files API, and a separate database role for migrations.

Docker Compose has a shorter list: agent identity, or a separate database role for migrations. On either platform, the customized steps come up while you're preparing the new release, ahead of the maintenance window.